A cloud administrator at a game studio, Kenji, has developers working in two AWS Regions. They want Claude Opus 5.6 in Claude Code on Amazon Bedrock, and the studio accepts that prompts and responses will be kept. Kenji changed a setting in one Region, yet the second team's requests are still rejected.

To use Claude Opus 5.6 with data retention, the Amazon Bedrock data retention mode named `aws_review` has to be on in each AWS Region where the model is used. Kenji's fix is to turn on `aws_review` in the second Region as well. He should tell both teams what the mode involves: AWS can review their prompts and responses.

These steps don't apply to AWS GovCloud (US), which has separate guidance on who can use Opus 5.6 there.